A consultant wants to put contract questions to a folder of payer agreements, but the environment she works in has no `claude` command-line tool. She wonders what would read the documents there.

The Claude for Healthcare plugin, which Anthropic labels experimental, includes a reader agent for this, defined in `agents/documents-reader-mcp.md`. It has two jobs in the Contract Reasoning skill. Where the `claude` CLI is present, the direct sweep reads the contracts with `claude -p`, and the reader only rescues documents that the sweep couldn't finish. On surfaces with no `claude` CLI, the reader does the whole sweep itself.

Since it processes untrusted contract text, it is granted exactly five engine tools: `find` and `coverage` (its only writes), plus `doc_search`, `doc_text` and `shard_prompt`. It has no `sql`, `write` or `drop`.